**One key for a run's events and threads**

Collecting everything about one workflow run, an execution of an agent-written multi-agent program in the Claude Managed Agents beta, takes a single key. Match it on each `workflow_run.*` event, and match it on `session.thread_created` to find the run's threads. A missing value (`null`; `None` for Python and Rust, `nil` for Ruby, `Optional.empty()` for Java, `""` for Go) occurs solely on a `workflow_run.error` with no run created. The key is the `wrun_…` identifier `workflow_run_id`, written `WorkflowRunID` in C# and Go, `workflowRunID` in PHP, and `workflowRunId` in Java.